Six phases make up a high school science lesson that starts with an observable phenomenon and ends with students checking their own thinking: Launch Phenomenon → Investigation → Scientific Argumentation → Explanation/Modeling → Science-Society Connection → Formative Check. Three emphases define this band for grades 9–12, namely mathematical modeling, societal dimensions and sustained investigation. The sequence is laid down in `references/science.md`, the file that Anthropic's `k12-lesson-plan-creation` skill loads when the subject is science, in the anthropics/k12-teacher-skills repository on GitHub.